Fixed steps are a workflow, and a workflow is plain code, so a subagent built on them can be folded into the main agent with the fixed part in a tool and the judgment (choosing, explaining) in a skill. Tool search, which loads definitions on demand, answers the objection of many tools. On-demand loading of a skill's body answers a long prompt. A distinct persona yields to the rule of one voice per agent, and another internal team's ownership transfers to the skill and its eval. These are the five reasons for a separate context that Anthropic's single-agent-loop-kit audit rejects.